Matching on a role name feels too coarse to the platform engineer at a freight-quote marketplace. She also wants Claude API access tied to the company's AWS organization, and she had planned to build a small proxy to inspect tokens.

The federation rule in Workload Identity Federation can perform that check. Besides the role ARN in `sub`, a token from the AWS STS `GetWebIdentityToken` API carries a claim named `https://sts.amazonaws.com/`. It contains `aws_account`, `org_id`, `principal_id`, and any `request_tags` that the caller passed.

For finer control than audience and role ARN provide, a rule can match on these values with a `condition` written in Common Expression Language (CEL). The engineer's condition would test `org_id`. A condition on `request_tags` depends on the workload passing those tags when it requests the token.